# How to run the lesson 5 evaluation in Anthropic's prompt evaluations course

Anthropic's prompt evaluations course is kept in the anthropics/courses repository on GitHub and has nine lessons on implementing evaluations with the Anthropic API. The fifth lesson is titled "Promptfoo for evals: an introduction", and its files are in the folder `prompt_evaluations/05_prompt_foo_code_graded_animals`. Promptfoo is the tool that this lesson introduces for evaluations, and it is used from the command line. The README in the lesson folder gives three steps, which come in a fixed order.

**Step 1: Set the API key.** To get started, set your `ANTHROPIC_API_KEY` environment variable. This step comes before any promptfoo command.

**Step 2: Run the evaluation.** With the variable set, run:

```
promptfoo eval
```

**Step 3: Look at the results.** After the evaluation has run, you can view its results with a second command:

```
promptfoo view
```

The two commands do separate jobs. Running the evaluation is the job of `promptfoo eval`, and `promptfoo view` is what you use afterwards to see the outcome.

If you are new to the course, its main README recommends starting from the beginning with the "Evaluations 101" lesson, since each lesson builds on key concepts taught in the earlier ones. Lesson 5 follows "Writing a classification eval" and precedes "Writing classification evals with promptfoo".